To be accepted at the end of a cost-reduction search, a Claude-powered app's final (model, prompt, effort) configuration has to hold quality near the incumbent's, beat its cost by a stated margin, and show the predicted mechanism in the data. These standards are fixed in writing ahead of the confirming run, which draws on held-out cases where they are available. They are the three adoption gates, named quality band, cost margin and mechanism, and the run they judge is the joint confirm.